A birdwatching app will be featured in a national magazine, and its capacity plan has two lines: tokens per minute against the rate limits, and dollars per month against the spending ceiling. The jump from a trickle of users to thousands is expected within hours.

The plan is missing a third constraint. Claude Platform on AWS applies ramp limits, which cap how fast an organization's token usage on a model can grow. They are in addition to what the usage tier sets, namely the rate limits and the monthly spend cap. A tier describes how much is allowed, while a ramp limit concerns the pace of the increase on a given model. The developer should therefore add the speed of growth to the plan alongside the peak volume and the monthly cost.